**Sandbox images: rebuild before enabling file copying on Kubernetes**

Sandbox images for self-hosted Claude Managed Agents on Kubernetes have a prerequisite for file copying, the part of the preview Files API that moves files in and out of agent sandboxes. Every one of them, including any custom image you maintain, must be built with the scripts and the `ant` CLI version found in your release's archive. Finish those builds first and turn on copying afterward. If an earlier image is still in use, new sandbox pods can't run any session.